The finance lead at a small publishing firm had already budgeted for quicker model output on Claude Opus 4.6. When the editors asked to move to Claude Opus 4.7, he worried that the terms would change and that he would have to redo his estimates.

The feature in question is fast mode, Anthropic's research preview that generates output much faster at premium pricing. When Anthropic added Claude Opus 4.7 to it on May 12, 2026, the company stated that pricing, rate limits and access were the same as for fast mode on Opus 4.6. The price terms and rate limits he had planned around for Opus 4.6 therefore matched those for Opus 4.7 at that time. Access was by waitlist, and the changelog entry was marked Beta for API accounts.